**Should my scheduled weekly report start with a plain message?**

*I've been kicking off everything with a chat message. For a Claude Managed Agents deployment that builds one weekly report, is that still the way to go?*

For that job, put a `user.define_outcome` event plus a rubric in the deployment's `initial_events`, the events that begin each run. This is the same default that applies to ordinary Managed Agents sessions: when a run exists to produce one deliverable, define the outcome and draft a starter rubric for it. A weekly report qualifies, as do a compliance scan's findings file and a dataset. Keep `user.message` for scheduled runs that are conversational or that have no checkable output. Scheduled deployments are in beta under the `managed-agents-2026-04-01` header.